**A routed authorization server without split metadata**

Consider a Claude Enterprise MCP tunnel that carries a route to your OAuth authorization server, which is either internal to your network or has a source-IP allowlist that blocks Anthropic. You haven't published split metadata. This combination rules out the standard add-connector steps, since they finish with the tunnel's OAuth option switched off. What you do instead is set the **Tunnel OAuth configuration**. Having no route at all, or having both a route and split metadata, leads to other procedures.